# Troubleshooting: Claude ignores a discovered skill in the Claude Agent SDK

**Symptom.** A skill, meaning a `SKILL.md` file in its own directory such as `.claude/skills/security-check/`, is found by the Claude Agent SDK, but Claude never uses it.

**Check 1: the `skills` option.** The `skills` option on `query()` controls which discovered skills Claude can invoke in the main conversation. If you passed a list, Claude can invoke only the names in it. This Python configuration leaves out `security-check`:

```python
from claude_agent_sdk import ClaudeAgentOptions

options = ClaudeAgentOptions(skills=["pdf", "docx"])
```

When Claude attempts a skill that the list omits, the Skill tool responds with `Skill <name> is not in this session's skills allowlist`. There are two ways forward:

* Add the name: `skills=["pdf", "docx", "security-check"]`.
* Leave the list unchanged and send `/security-check` as the prompt. Direct dispatch with `/<name>` does not require the skill to be listed.

**Check 2: the description.** Claude invokes a skill when a request matches its description, so the `description` field needs to be specific and to contain relevant keywords. A frontmatter block like this one states what the skill does:

```markdown
---
name: security-check
description: Run a security vulnerability scan
---
```

The Agent Skills best practices give guidance on writing effective descriptions.

**Check 3: the skill file itself.** For general problems such as YAML syntax errors and debugging, use the troubleshooting material for Claude Code skills. The authoring guidance in the Claude Code skills guide holds for Agent SDK sessions too, including its coverage of frontmatter fields, arguments, dynamic context and skill locations.